**Q: I'm pretty new to all this. I have a half-finished proposal I want someone to poke holes in, plus a dataset I don't really understand. Which Anthropic product is meant for that sort of back-and-forth?**

That is Claude, the product Anthropic describes as a thinking partner for big ambitions. You work with it in conversation, and both of your tasks match what it is suited to. Poking holes in the proposal is pressure-testing a draft, and getting a grip on your numbers is making sense of a dataset. Working through a problem is a third use of the same kind.

Claude Academy (academy.claude.com) has free learning material on Claude from Anthropic's education team.